**Which `anthropic-version` value do I send for older Claude models on Bedrock from Rust, and does it depend on the client module?**

It does depend on the module. For Claude 4.6 and earlier on Amazon Bedrock, the Claude API Rust SDK has no older release you could pin, so you set the version header on the call yourself. The value to add is:

```rust
.header("anthropic-version", "bedrock-2023-05-31")
```

If your client comes from `anthropic::platforms::bedrock_mantle`, use the other value:

```rust
.header("anthropic-version", "2023-06-01")
```

Dropping to a 0.0.x version of the `anthropic` crate isn't an alternative. The official SDK starts at 0.1.0, and the 0.0.x versions are a community crate with a different interface.